How can you tell whether an existing MCP tunnel needs the upgrade guidance before its certificate authority (CA) is replaced in Claude Enterprise? Open the tunnel's page in claude.ai and look for a **Connect tokens** section. If it is absent, or if you see **Beta token** or a **Beta** badge, the tunnel is a research preview tunnel, and the instructions for upgrading from research preview come ahead of any CA work.